The research group of the Binder Gauntlet developability reference panel contains 8 proteins, each taken from a PDB entry. DBL1_03 and DBL2_02 are de novo PD-L1 binders (PDB 7XYQ, 7XAD), and Top7 is a de novo fold that is not a binder (PDB 1QYS). The engineered scaffolds are an anti-EGFR adnectin (PDB 3QWQ), the anti-HER2 DARPin H10-2-G (PDB 4HRN), an unselected consensus DARPin (PDB 2QYJ), the anti-HER2 affibody ZHER2:342 (PDB 3MZW) and an anti-CTLA-4 anticalin (PDB 3BX7).